`grant_required` may be the answer when a platform registers a customer's bucket under that customer's user profile ID in Enterprise Frontier Safeguards (EFS) on Claude Platform. The platform should contact its Anthropic account team about it. One workaround is ruled out: the registration must not be retried with the user profile ID left off.